**Decision guide: when to take Claude Academy's "Generative AI fundamentals" lesson**

"Generative AI fundamentals" is a lesson in the AI Fluency Framework Foundations course on Claude Academy. It has two learning goals. By the end, a learner should be able to define generative AI and say how it differs from other AI types, and should be able to recognize the key characteristics and technological foundations of generative AI. The cases below match common needs to what the lesson offers.

**You cannot yet say what makes AI "generative."** The lesson addresses this directly. Its starting point is that generative AI creates new content, whereas other types of AI only analyze what already exists.

**You use Claude and want to know how it works.** The lesson's video walks through how large language models (LLMs) like Claude actually work, along with the technological journey that made them possible.

**You want to know how these systems learn.** The video explains learning through pre-training and fine-tuning.

**You keep meeting the terms "context window" and "emergent capabilities."** Both concepts are discussed in the video.

**You need to brief a colleague who is new to the subject.** The two learning goals make a usable checklist. After the lesson, the colleague should be able to give a definition that separates creating content from analyzing it, and should be able to recognize the technology that generative AI rests on.